**Troubleshooting: one Anthropic Go SDK call produces several requests, or fewer than expected**

*Symptom: a single `client.Messages.New()` call shows up as three requests to the Claude API.*
This matches the default. The Anthropic Go SDK makes the first attempt and allows up to two retries for certain errors. For most methods, `client.Messages.New()` among them, the retried failures are connection errors, timeouts, 408 Request Timeout, 409 Conflict, 429 Too Many Requests and 5xx server errors.

*Symptom: a 5xx response to `client.Messages.New()` was not retried, or an unlisted status was.*
Look for an `x-should-retry` response header. For most methods, its value of `true` or `false` takes priority over the status code. The `DumpResponse(true)` method on `*anthropic.Error`, the SDK's API error type, returns the serialized HTTP response for inspection.

*Symptom: the pause between attempts varies.*
A `retry-after` header sets the wait. Without one, the SDK applies a short exponential backoff.

*Symptom: a create method gave up at once.*
Some create methods, such as `client.Beta.Agents.New()`, are retried in fewer cases to avoid duplicate resources. They retry only on a 429 response or when the SDK cannot connect and so never sends the request, and `x-should-retry: true` does not change that.

*Fix: change the retry count.*
The option `option.WithMaxRetries()` has a default of 2. Passing it to the client affects every request, and `0` turns retries off. Passing it after the parameters overrides the count for one call.

```go
client := anthropic.NewClient(option.WithMaxRetries(0))

message, err := client.Messages.New(
	context.TODO(),
	anthropic.MessageNewParams{
		MaxTokens: 1024,
		Messages: []anthropic.MessageParam{
			anthropic.NewUserMessage(anthropic.NewTextBlock("What is a quaternion?")),
		},
		Model: anthropic.ModelClaudeOpus5_6,
	},
	option.WithMaxRetries(5),
)
```